An investment team setting up an agent for earnings night has several steps to cover: reading the earnings materials, comparing results with consensus and with the team's model, updating that model and drafting a first-take note. As a place to begin on these steps, the guide "The AI investment firm," published by Anthropic, points to Anthropic's financial services plugins.